**How does the decision table evaluate a control whose only record is a row 10 placeholder? (Compliance API, Security posture daily check.)**

It reads the placeholder as if it were an `attested` activity at the entry's `attested_at`, with a value that pairs with its `status`, if any value does. For example, `attested_completed` pairs with `completed`, while `attested_accepted_risk` and `failed_check_accepted_risk` pair with `accepted_risk`.

A row 10 placeholder covers an attestation that the response shows and your stored activities lack. Build it from the response entry, mark it as having no activity, and keep it apart from real stored activities. Update its `status` and `state` on every run that shows the attestation.